In a Claude API request body, `task_budget` sits one level down, inside `output_config`. It declares an advisory token budget for the model's full agentic loop. Because task budgets are in beta, the request also needs the header `task-budgets-2026-03-13`. The Python SDK sends that header through the `betas` argument of a `client.beta.messages` method:

```python
with client.beta.messages.stream(
    model="claude-opus-5-6",
    max_tokens=128000,
    output_config={"task_budget": {"type": "tokens", "total": 64000}},
    messages=[{"role": "user", "content": "Map the modules in this project."}],
    betas=["task-budgets-2026-03-13"],
) as stream:
    response = stream.get_final_message()
```